**What license is claude-code-base-action under?**

The Claude Code Base Action, published in the GitHub repository `anthropics/claude-code-base-action`, is licensed under the MIT License. This is the GitHub Action that lets you run Claude Code inside GitHub Actions workflows and build custom workflows on top of it. Its README states the license in one line and directs readers to the project's LICENSE file for the details, so that file is the place to read the MIT terms.